**How can Claude see a screenshot of what went wrong in my tool?**

I'm building a screenshot tool with `betaZodTool` in the Anthropic TypeScript SDK. Sometimes the page renders broken, and honestly a picture explains that better than any message I could write. Do I attach it to the error I throw?

**Answer:** Don't throw in that case; return the image from the tool's `run` function. A thrown `ToolError` is limited to a string or text blocks, because the Claude API rejects error results with other content. A return value from `run` can be an array holding an image block:

```typescript
run: async (input) => {
  const result = await takeScreenshot(input.url); // your own function
  return [
    {
      type: "image",
      source: { type: "base64", data: result.screenshot, media_type: "image/png" }
    }
  ];
}
```